To route questions between two company filings, a freelance developer wrote an if-statement that looks for "Lyft" or "Uber" in the text. He would rather not maintain keyword rules, yet he also doesn't want every question sent to both filings.

A LlamaIndex ReAct agent, which reasons about which tool to call, can make that choice. In the Claude Cookbook's ReAct agent tutorial (March 2, 2024, Python, LLM set to Claude Opus 5.5), each filing's query engine became a `QueryEngineTool` with a name and a description. The tool `lyft_10k` was described as providing "information about Lyft financials for year 2021", and `uber_10k` likewise for Uber.

```python
response = agent.chat("What was Lyft's revenue growth in 2021?")
```

In the notebook's recorded run, the agent called `lyft_10k` once, left `uber_10k` untouched, judged the observation sufficient, and answered without additional tools.